**Data retention on Claude Models on Google Cloud (Anthropic managed)**

Claude Models on Google Cloud (Anthropic managed) is the Claude API, run by Anthropic and reached through a Google Cloud project. Google Cloud handles access and billing, but Anthropic is the data processor. Not all processing stays inside Google Cloud: some supporting services, Anthropic's trust and safety systems among them, process data outside it.

Retention follows the policy of the Claude API. The model-specific requirements in that policy apply on this offering too, so the choice of model can affect how long data is kept.

Zero data retention (ZDR) is an arrangement that you request from your Anthropic account representative. Setting up the offering creates a new Anthropic organization for your Google Cloud project, and a ZDR arrangement held by another Anthropic organization does not extend to it. A company that already has ZDR elsewhere still has to request it for the new organization.

Even with an arrangement in place, ZDR might not cover every model. A group known as Covered Models, which includes Claude Opus 5.6, requires 30-day data retention unless the organization qualifies to use those models under ZDR. Your account representative can tell you whether you qualify. An organization that does not qualify has two options: run the workloads that need ZDR on a model that has no 30-day requirement, or use one of the other ways to use a Covered Model.

These rules also affect teams coming from Claude Models on Google Cloud (Google managed), who should review data retention before they move any workload that relies on a ZDR arrangement.